**How the GitHub MCP credential reaches a session**

In Claude Managed Agents (beta), the credential for GitHub MCP is kept in a vault, an object that Java code creates with `client.beta().vaults().create(...)` and identifies by an ID such as `"vlt_01ABC..."`. For a session to be tied to that vault, the ID is supplied when the session is created. It is written on the `SessionCreateParams` builder that also declares the GitHub repository resource, and the method that accepts it is `.addVaultId(...)`.

```java
SessionCreateParams.builder()
    .agent(agent.id())
    .environmentId(environment.id())
    .addVaultId(vault.id())
    .addResource(BetaManagedAgentsGitHubRepositoryResourceParams.builder()
        .url("https://github.com/org/repo")
        .mountPath("/workspace/repo")
        .authorizationToken("ghp_your_github_token")
        .build())
```